Lena heads sales at a freight brokerage and worries that a nightly research job would redo the same work and never learn from her reps' corrections. Anthropic's business development team built two things into its overnight prospecting skill, the scheduled Claude task that researches every account in a rep's book. As John Albert described in an August 7, 2026 article, the skill keeps a small memory file and ledger, which prevent repetitive or duplicative work. Separately, each business development rep (BDR) can give feedback on Claude's results, and that feedback goes back into the skill. Albert, a BDR on the team, says this feedback is why the workflow becomes increasingly useful over time.